`client.messages.batches.create()` in the Anthropic TypeScript SDK (`@anthropic-ai/sdk`) submits a batch to Claude's Message Batches API. It takes a `requests` array in which every entry has a `custom_id`, which labels the request, and a `params` object holding Messages API parameters. The returned batch object includes an `id` and a `processing_status`.

```typescript
import Anthropic from "@anthropic-ai/sdk";

const client = new Anthropic();

const messageBatch = await client.messages.batches.create({
  requests: [
    {
      custom_id: "request-1",
      params: {
        model: "claude-opus-5-6",
        max_tokens: 16000,
        messages: [
          { role: "user", content: "Summarize climate change impacts" },
        ],
      },
    },
  ],
});

console.log(`Batch ID: ${messageBatch.id}`);
console.log(`Status: ${messageBatch.processing_status}`);
```